**Q: A user says her personal skills from `~/.agents/skills/` never show up in our hosted agent. Is our scanner broken?**

Probably not. A cloud-hosted or sandboxed agent has no access to her local filesystem, so user-level Agent Skills (those under her home directory) don't exist in its environment. Organization-level skills are absent from the sandbox too. Scanning can't find them, so you have to provision them from an external source. Some ways to do that:

- Clone a configuration repository that holds the skills.
- Accept skill URLs or packages through your agent's settings.
- Let users upload skill directories through a web UI.

Once the skills have been brought in by one of these routes, parsing, disclosure and activation work as they do for a local agent.